**I'm new to this. Does OffDeal only help owners sell their companies, or can it help with buying one or raising money too?**

At the time of Anthropic's case study on OffDeal, the AI-native investment bank's focus was sell-side M&A, meaning it helped founder-led businesses sell their companies. The firm planned to expand beyond that focus by adding three services: buy-side advisory, capital raises and debt origination. The case study presents these as plans rather than as services already on offer, and as steps in OffDeal's work toward becoming a full-service investment bank. OffDeal is the firm behind Archie, a general-purpose agent built on the Claude Agent SDK.